**Questions and answers: memory store and Dreams access on Claude Models on Google Cloud (Anthropic managed)**

On this platform, each API route requires one Google Cloud IAM permission, and three predefined roles bundle them: Admin (`roles/claude.admin`), User (`roles/claude.user`) and Viewer (`roles/claude.viewer`).

*How many permissions cover memory stores?*
There are six. All three roles hold `memoryStores.get` and `memoryStores.list` (`GET /v1/memory_stores`). Only Admin and User hold `memoryStores.create` (`POST /v1/memory_stores`), `memoryStores.update`, `memoryStores.archive` and `memoryStores.delete`.

*Does a Viewer see only the store, or its contents too?*
A Viewer sees the contents as well. `memoryStores.get` authorizes the store, the memories under `/v1/memory_stores/{memory_store_id}/memories`, and the version history under `/v1/memory_stores/{memory_store_id}/memory_versions`.

*Which permission removes one memory?*
That is `memoryStores.update`, which also covers updating the store and creating or changing a memory. `memoryStores.delete` applies to the whole store:

```
DELETE /v1/memory_stores/{memory_store_id}/memories/{memory_id}   memoryStores.update
DELETE /v1/memory_stores/{memory_store_id}                        memoryStores.delete
```

*Is there a dedicated permission for redaction?*
No. Redacting a memory version with `POST /v1/memory_stores/{memory_store_id}/memory_versions/{memory_version_id}/redact` falls under `memoryStores.update`, so a Viewer can't do it.

*Can a Viewer cancel a dream?*
It can't. Viewer includes `dreams.get` (`GET /v1/dreams/{dream_id}`) and `dreams.list` (`GET /v1/dreams`). The permissions `dreams.create`, `dreams.archive` and `dreams.cancel` (`POST /v1/dreams/{dream_id}/cancel`) belong to Admin and User.

*Is Dreams generally available?*
Dreams is a research preview feature, and you have to request access to it.